**How `BetaAbstractBrowserToolset20260801` treats missing members**

`BetaAbstractBrowserToolset20260801`, the base of a custom driver for the beta browser toolset in the Python and TypeScript SDKs, tolerates partial implementations. Any member (browser action) that your subclass leaves out is sent to the Claude API as disabled. Should Claude call such a member regardless, the SDK answers with an error and the run carries on. One exception applies: overriding `execute` changes which members are sent as disabled, because the SDK then counts every member as implemented.